A treasury analyst has a sheet with many kinds of fault at once. If everything changed in a single pass, she could not tell which correction caused which result, so she would like to check the work in stages.

That is how the clean-data-xls skill proceeds. The skill belongs to the financial-analysis plugin in Anthropic's anthropics/financial-services repository, and it applies fixes one category at a time in this order:

1. Whitespace
2. Casing
3. Number conversion
4. Dates
5. Deduplication

After each category, it tells Claude to show the user a sample of what changed and to get confirmation before moving to the next one. The analyst would see trimmed cells before casing is touched, and converted numbers before dates are standardized. The skill also tells Claude to report a before/after summary of what changed.